A protocol draft should agree with itself, rest on prior research and use the right vocabulary for its intervention type. In the clinical-trial-protocol skill from anthropics/healthcare, that means a synopsis table matching the table of objectives and endpoints, a design rationale and background built on the skill's own Phase 1 research findings, and correct use of device or drug terms. Claude confirms each point before finalizing, as part of the quality checks of Step 2, Protocol Foundation.